Consistent naming across a case's files is the reason behind the filename rule for end-of-semester handoff memos in Claude for Law School Clinics, the legal-clinic plugin in Anthropic's claude-for-legal repository. The memo reuses an identifier that the case already has, which can be found in either the intake record or `deadlines.yaml`. That identifier is the case_id, and the resulting file is `[case-id].md`.